**Q: We run Claude Code on Amazon Bedrock. As I remember it, Bedrock was left out of the Sonnet 4.5 default change at first and got it a few releases later. Do I have that right?**

Yes, the changelog supports that sequence. Claude Code 1.0.88 updated the default Sonnet model on Bedrock to Sonnet 4. Claude Code 2.0.1 then skipped the Sonnet 4.5 default model setting change for both Bedrock and Vertex. Version 2.0.8 updated the Bedrock default Sonnet model to this identifier:

```
global.anthropic.claude-sonnet-4-5-20250929-v1:0
```

The 2.0.8 entry names only Bedrock, while the skip in 2.0.1 applied to Bedrock and Vertex together.